**Why building a skill may need files from the user**

Brand assets, templates, and documentation are materials that a user may have to supply before a Claude skill can be implemented. In a `brand-guidelines` skill, for example, the brand assets or templates would go in `assets/` and the documentation in `references/`. The need can arise at the outset, since the first things to build are the reusable files under `scripts/`, `references/`, and `assets/`. That ordering is set by Step 4 of the skill-creator skill in `anthropics/financial-services`.